**Watching the first minute of a Claude Code session**

The `Esc` key is the first steering control to reach for in a Claude Code session. The recommended practice pairs it with early attention: watch the first minute of Claude's work, and press `Esc` as soon as Claude drifts from what you intended. Configuration doesn't remove the need for this. However much setup a project has, none of it replaces a person noticing that Claude is heading somewhere unintended and stepping in at that moment.